Diego's team already describes support tickets with a Zod definition in its TypeScript frontend and a Pydantic model in its Python service. He wants an agent to return tickets in that shape, and he was about to retype the fields as raw JSON.

He can skip the retyping. The Claude Agent SDK's structured output option (`outputFormat` in TypeScript, `output_format` in Python) has a `schema` value that holds a JSON Schema, and both libraries can generate it. For Zod he calls `z.toJSONSchema(schema, { target: "draft-7" })`; for Pydantic he calls `.model_json_schema()`.

```typescript
const Ticket = z.object({ subject: z.string() });
const schema = z.toJSONSchema(Ticket, { target: "draft-7" });
```

```python
class Ticket(BaseModel):
    subject: str

schema = Ticket.model_json_schema()
```

The Zod target is required because the SDK validates with draft-07 and rejects schemas that declare a newer version, while Zod defaults to draft 2020-12.